Old forecasts and old reasoning pile up in a ski resort's snowmaking planner, a TypeScript agent on Claude Sonnet 5.6 that runs all night. Its developer wants both thrown out and needs to know what the request must contain.

Context editing (beta) on the Claude API removes stale content from a transcript, and it takes three settings. The call goes through `client.beta.messages.*`. It carries the beta `context-management-2025-06-27`. The strategies go in `context_management.edits`: `clear_tool_uses_20250919` clears old tool results such as the forecasts, and `clear_thinking_20251015` clears thinking blocks.

```json
{
  "context_management": {
    "edits": [
      {"type": "clear_thinking_20251015"},
      {"type": "clear_tool_uses_20250919"}
    ]
  }
}
```

Cleared content is deleted, with no summary left behind. Claude Sonnet 5.6 is not warned before tool results go, so the developer either tests that it saves what it needs to memory in time or lists the tool in `exclude_tools`.